**Q: I've always checked `subtype == "success"` on the Agent SDK result and moved on. A colleague says that's not enough with structured outputs. Doesn't success mean I got my answer?**

Your colleague is right. On a Claude Agent SDK result message, the `success` subtype means only that the run ended without an error subtype. Taken alone, it doesn't establish that the run produced an answer.

Two more checks are needed, in TypeScript and Python alike. Treat the result as a failure if its `is_error` field is `true`, which happens, for example, when the final model request ended in an API error or a refusal. Also treat it as a failure if `structured_output`, the field that carries the data validated against your schema, is absent. Use the data only when the subtype is `success`, `is_error` is not true, and `structured_output` is present.